**Where is the database structure for Contract Reasoning defined, and at what point do citations get checked?**

The structure is in `schema.sql`, which sits in the `servers/documents/` directory of the Claude for Healthcare plugin. That file defines the tables, views and triggers of the skill's local SQLite database.

Citations are checked at insert time, against `documents.content`. Schema triggers verify exact citations as they are recorded, so a fabricated verbatim quote can't be stored, and citations are immutable after insert. The narrow exception is `judged` citations, used for non-contiguous evidence like table cells, which are model-attested with a recorded audit reference. The `citations.kind` column shows which kind a citation is.